**Reference card: paths to MCP proposals on extensions and on state**

Specification Enhancement Proposals (SEPs) are the numbered proposals for major changes to the Model Context Protocol (MCP). To open one on the Model Context Protocol docs site, use the path `/seps/<number>`; for example, `/seps/1850` reaches SEP-1850. All ten proposals on this card have the status Final, so each is finalized with its reference implementation complete.

The five Extensions Track proposals, newest first, are these:

| Path | Title | Created |
| - | - | - |
| `/seps/3415` | Events Extension | 2026-10-05 |
| `/seps/2663` | Tasks Extension | 2026-04-27 |
| `/seps/2640` | Skills Extension | 2026-04-23 |
| `/seps/2127` | MCP Server Cards - HTTP Server Discovery | 2026-01-21 |
| `/seps/1865` | MCP Apps - Interactive User Interfaces for MCP | 2025-11-21 |

Five Standards Track proposals deal with state and the flow of requests, again newest first:

| Path | Title | Created |
| - | - | - |
| `/seps/2549` | TTL for List Results | 2026-04-09 |
| `/seps/2567` | Sessionless MCP via Explicit State Handles | 2026-03-11 |
| `/seps/2260` | Require Server requests to be associated with a Client request | 2026-02-16 |
| `/seps/2322` | Multi Round-Trip Requests | 2026-02-03 |
| `/seps/2575` | Make MCP Stateless | 2025-06-18 |

In the second table, SEP-2575 has the highest number and the earliest creation date. TTL in the title of SEP-2549 stands for time to live.